**Q: I maintain a Claude Code mod that watches `session.append` for the output of `/compact`. It stopped matching after an update. What moved?**

The door changed. Output reaches `session.append` by a named door, and Claude Code 2.1.333 changed what `/compact` prints so that it arrives by door `compaction`. The changelog states plainly that this breaks mods that match `/compact`'s output on door `command`.

If your mod looks for `/compact` output on door `command`, it will no longer see it there on 2.1.333. Update the match so that it uses door `compaction` for that output. The change is described only for what `/compact` prints.